**Troubleshooting: An Image-to-CAD Workflow Delivers Models That Failed Grading**

**Symptom.** An app built with the Claude API converts images of metal parts into 3D models. Its final step reports issues with a rendering, yet the app treats the job as done. The design plan calls the feature "evaluator-optimizer."

**What the workflow should do.** The image-to-CAD workflow begins by giving Claude the image and asking for a description of the object. Claude is then asked to model the object with the CadQuery library, using that description. A rendering is created next, and finally Claude is asked to grade the rendering against the original image. Issues found during grading send the workflow back to the modeling step to be fixed.

**Cause.** The return path was named in the plan but never implemented. Workflow patterns such as evaluator-optimizer are repeatable recipes that have served other engineers well, but identifying one does nothing on its own. The code that implements it still has to be written by the developer.

**What to check.** Compare the app's code with the parts of the evaluator-optimizer pattern:

- Is there a producer, the part that takes input and creates output?
- Is there a grader, the part that evaluates the output against some criteria?
- When the grader does not accept the output, does its feedback reach the producer for improvement?
- Does the cycle repeat until the grader accepts the output, or does it stop after one grade?

**Fix.** Write the missing branch. After a grade that finds issues, pass the feedback to the CadQuery modeling step, create a new rendering and grade again. Finish only when the grader accepts the result.